# Four network misconceptions about Claude Desktop on 3P

**"Adding a host to `allowedEgressHosts` makes it reachable."**
In Claude Desktop on third-party (3P), that key sets the agent egress allowlist, which controls what the agent's web-fetch and shell tools can reach. Your corporate perimeter firewall is a separate, independent boundary that controls what the device can reach. If the firewall blocks a host, an entry in the key doesn't get traffic through.

**"The agent egress allowlist restricts everything the device sends."**
It doesn't. Sandboxed shell commands and Web Fetch in the Claude tab pass the allowlist first and the firewall second. Other traffic isn't blocked by the allowlist and goes to the firewall. Examples include inference, hooks that run a command, unsandboxed shell commands, and Web Fetch in Code sessions.

**"We can block `downloads.claude.ai` once the app is installed."**
On standard-installer devices, this breaks things. Chats, tasks, and Code sessions can't start until the device has the VM workspace bundle and the Claude CLI binary, and both come from that host. App updates often change one or both, after which the app downloads the new versions from there again. The exception is the offline installer variant, whose package already includes the two components.

**"Devices from the offline installer never contact `downloads.claude.ai`."**
They still request the Claude Code model catalog, the signed picker metadata served from that host. The catalog isn't required for the app to run.